Anthropic's growth-pulse skill, in the small-business plugin, sets a threshold for funnel drop-off. If one stage of the sales funnel is losing more than 70% of what enters it, the skill tells Claude to make that loss the headline sentence of the whole pulse, the growth report it writes for the owner. The rule applies regardless of what revenue did in the period.